Build logs at a language-learning app turn out to print an automation key in plain text. The company has three links from Claude to its lesson servers and hopes that cancelling the key is enough.

It isn't. The key is a Tunnels API key, and the links are research preview MCP tunnels in Claude Enterprise. An Owner first revokes each active key with **Manage keys** under **Tunnels API** on the **Tunnels** page in claude.ai. After that:

- Each tunnel's **Beta token** is treated as exposed. An Owner rotates it, which disconnects the tunnel clients that use it, and contacts the Anthropic account team.
- A tunnel marked "This is a beta tunnel" follows the beta tunnel steps, which remove its custom connectors and archive it permanently.
- Each tunnel is then checked.

If a cluster, host, or Owner's account could also be exposed, the compromised-tunnel procedure comes before these steps.